**Our self-hosted runner claims the session, and then nothing happens. Claude never replies to the first message. What should I look at?**

Check any proxy between the runner and Anthropic. Session streaming in a Claude Code self-hosted environment (public beta, Team and Enterprise plans) uses server-sent events over HTTPS, so a proxy in the path must not buffer responses. When a runner, the process that executes cloud sessions on your hosts, picks up a session but Claude never answers its first message, the way your proxy treats long-lived responses may be the cause. Corporate egress proxies are supported, so the proxy can stay in place as long as it passes streamed responses through without buffering them.